Customers of a greeting card service occasionally find angle-bracket markup inside a generated birthday message. The service runs Claude Opus 5 with thinking disabled. The developer's first patch was a prompt line forbidding thinking tags by name, and it helped less than hoped.

With thinking disabled, Claude Opus 5 can emit `<thinking>` tags or other internal XML tags into its visible response. Instructions that call out thinking tags by name are less effective than a general rule, so the prompt should avoid naming them and say:

```text
Do not include internal or system XML tags in your response.
```

Any system prompt rule telling the model not to think or not to reason should also go, because it increases tag leakage. Where the service can allow it, the primary mitigation is keeping thinking enabled and lowering effort to control cost.